The deploy that Ingrid was watching finished an hour ago, yet Claude Code is still checking on it at regular intervals. She is a site administrator for a regional news outlet, and she remembers stopping a similar repeating check last month with a single key.

What she set up is a loop, the Claude Code feature that runs a prompt on an interval between turns. How a loop stops depends on which kind it is. A self-paced loop stops when the user presses Escape while it waits for its next run, which is what Ingrid remembers doing. A loop on a fixed interval keeps running until the user asks Claude to cancel it or seven days pass. Today's loop has a fixed interval, so Ingrid tells Claude to cancel it instead of leaving it to run out the seven days.